**Briefing: drift and contradictions in the Zoom Meeting SDK Unreal package**

*Subject.* The partner-built Zoom plugin for Claude (GitHub repository anthropics/knowledge-work-plugins) lists three "Contradiction/Drift Notes" in its Unreal Meeting SDK versioning reference. The local package observed in that reference was `zoom-meeting-sdk-unreal-engine-6.1.5-full`, version `v6.1.5.43366`, for Unreal Engine `v5.4.3`.

*Changelog link.* When the reference was written, the `CHANGELOG.md` file inside the Unreal package pointed to a Windows changelog URL. The reference labels this a packaging inconsistency.

*Documentation that leans on Windows.* The Unreal wrapper is the layer that brings the Meeting SDK into Unreal projects. Where a method is unchanged, the wrapper's docs reference base behavior from the Windows SDK. The advice attached to this note is to verify those assumptions for each wrapper release.

*Version lag.* The Unreal wrapper package trailed the current mobile and desktop package streams. This observation is limited to the workspace snapshot that the reference examined.

*How the notes relate.* Two of the three involve Windows material turning up in an Unreal context, but they differ in kind. The changelog link is described as an inconsistency in how the package was put together, whereas the docs' reliance on Windows SDK behavior is something a developer is told to test release by release. The third note compares Unreal with other platforms and concerns version numbers only.